**How would my client recognize a strict tool call that Claude started streaming but never finished, and what should it do with the fragment?**

On the Claude API, a streamed call to a tool with `strict: true` can end unfinished after you have already received part of it. The unfinished `tool_use` block shows three signs:

- It stays open, because no `content_block_stop` event arrives for it.
- Its input is cut short.
- No other block comes after it.

Track which blocks received `content_block_stop`, and treat a `tool_use` block that lacks one at the end of the stream as unfinished. Keep that open block out of your next request. Don't execute it either: tool calls are safe to run only when the stream ends with `message_stop` and the stop reason is `tool_use`.